**Q: Channels covered by the OneSignal connector for Claude?**

Six are named in the Claude marketplace listing for the OneSignal MCP server: push, email, SMS, RCS, in-app messaging, and Live Activities. The listing says that AI agents using the server can "help create personalized omnichannel messaging" across those channels, where omnichannel means messaging that spans several channels. The OneSignal MCP server is the connector that gives agents direct access to OneSignal's customer engagement platform, and helping with message creation sits alongside its other listed uses, such as exploring templates and segments or troubleshooting delivery.